**Does the claude-md-improver skill only look at one CLAUDE.md file, the one I point it to?**

No. The claude-md-improver skill, which is the audit tool in the CLAUDE.md Management plugin from the Claude marketplace, scans your repository for all CLAUDE.md files. A repository that contains several of them has each one included in the scan. The skill then evaluates the files it finds against quality criteria, and the plugin's listing names four: commands, architecture, gotchas and conciseness. The results of that evaluation go into a quality report on the repository's CLAUDE.md files.